**sec-default at `tool.register`: the allowlist rule**

At the `tool.register` event, Claude Code's sec-default mod treats callers by tier. A caller in the organization's `prepend` or `append` tier continues past the user tier, which holds the plugins a person installs. A `user`-tier caller is refused by name while managed settings hold `allowedMcpServers`. The key only has to be set at all, so an empty value counts too. Should the hook fail before it passes the call on, a `user`-tier caller is refused and every other caller continues past the user tier.